**GKE 1.36.3-gke.1767000 as a boundary for Agent Sandbox migration**

Version 1.36.3-gke.1767000 of Google Kubernetes Engine (GKE) separates two paths for self-hosted Claude Managed Agents installs that still use the Agent Sandbox add-on's `v1alpha1` API. Before that version, GKE serves `v1alpha1`, so hold automatic upgrades and then move to `v1beta1`. From that version up to, but not including, 1.37.2-gke.1325000, GKE serves both APIs and unmoved sandboxes can break. In that range, hold upgrades and move immediately.